**Q: My app sends the same large PDF to Claude on every request. Is there a way to stop re-sending it?**

Yes, use the Claude Files API. You upload the PDF one time to Anthropic's secure storage, and the upload returns a unique identifier called a `file_id`. Later Claude API requests point to that ID, so the content itself does not have to be uploaded again with each call. The approach is create once, use many times.

In the Python SDK, the one-time step looks like this:

```python
uploaded = client.files.upload(
    file=("document.pdf", open("/path/to/document.pdf", "rb"), "application/pdf"),
)
file_id = uploaded.id
```

Keep `file_id` in your application and reference it in each Messages request that needs the document.